**Advisor tool: HIPAA status**

The advisor tool is not HIPAA eligible. This beta Claude Platform feature, which lets an executor model consult a higher-intelligence advisor model mid-generation, has two separate data handling statuses. For zero data retention it is eligible, with restrictions applying to Covered Models such as Claude Opus 5.6. For HIPAA it is listed as not eligible.